**Q: We set our default model in Claude Enterprise and emailed everyone our model guidelines. That's model choice handled, right?**

Not entirely. A default decides where new conversations start, but members can still pick another model. The model picker is also sticky out of the box, so new conversations open on whatever model a person used last unless you turn on "Always start with the default model and effort level."

For that reason, admins should audit from time to time which models people are really selecting. The Analytics page at claude.ai/analytics shows spend by model, which is one place to look. When actual usage sits far from your defaults, check whether the guidance you sent is getting through to users.